A pet-feeder companion service crashed just after its Claude agent asked it to dispense a meal. On restart, the session shows that request unanswered, yet the service's own database already holds the call's ID.

With Claude Managed Agents (beta), a stored ID means that this custom tool call, which your code executes, must not run again. Resend the output if you saved it. If you didn't, send an error result stating that the outcome is unknown. In C#, with `call` as the waiting event and `saved` as your stored output or null:

```csharp
var result = new BetaManagedAgentsUserCustomToolResultEventParams
{
    CustomToolUseID = call.ID,
    Content = [new BetaManagedAgentsTextBlock { Text = saved ?? $"{call.Name}: the outcome is unknown" }],
    IsError = saved == null,
};
await client.Beta.Sessions.Events.Send(session.ID, new() { Events = [result] });
```

This works only if each ID is stored before its tool starts and each output before it is sent, in storage that outlives the client.